**Questions and answers about `apply-seccomp`**

*What is it?*
`apply-seccomp` is a static binary included in the Anthropic Sandbox Runtime (srt) package. It has the seccomp BPF (Berkeley Packet Filter) filter compiled in, and srt uses it on Linux to block the creation of Unix domain sockets.

*Which systems can run it?*
Builds exist for x64 and arm64, and srt chooses between them by detecting the architecture automatically. Although the filter is tied to an architecture, it does not depend on libc, so glibc and musl both work.

*Does anything have to be compiled or installed for it?*
No. The binaries are pre-built and the BPF filters pre-generated for both architectures, so this feature requires no compilation tools or external dependencies at runtime.

*What about other architectures?*
They are not currently supported. Setting `allowAllUnixSockets: true` in the configuration lets srt sandbox there, but without Unix socket blocking.

*What does it do when a command starts?*
After the outer bwrap (bubblewrap) sandbox is set up, `apply-seccomp` creates a nested user+PID+mount namespace and remounts `/proc`. It becomes PID 1 of that namespace, acting as init and reaper. Next it forks, applies the filter with `prctl()` and execs the user command. That command then has Unix socket creation blocked on top of all the other sandbox restrictions.

*Can the user command ptrace it?*
It cannot. The inner PID 1 makes itself non-dumpable by setting `PR_SET_DUMPABLE=0`, so it is not ptraceable.

*What happens if the nested namespace cannot be created?*
The binary aborts. It does not fall back to running without isolation.